The funding-digest skill in the S&P Global plugin accepts specific companies from the user and adds them directly to the company universe, the list of companies that the digest covers. Those names still go through pre-validation triage, in which `get_info_from_identifiers` shows whether each one resolves and what its `status` is. The skill's instruction reads: "Never skip validation — even well-known brand names can fail silently."